The agent list looks wrong. A developer on a sheet-music cataloging product has just logged in to the `ant` CLI, yet `ant beta:agents list` doesn't show the Claude Managed Agents that his teammates say are there. Logging in a second time changes nothing, and his shell startup file is full of exports left over from older projects.

One cause worth ruling out is that an environment variable can override the `ant` CLI's login. Running `ant auth login` successfully therefore doesn't prove that the login is the credential in use. The check is:

```bash
ant auth status
```

This command warns when an environment variable is overriding the login, and it shows the organization and workspace that he is logged in to. If the warning appears, his shell environment is the place to look. If it doesn't, he can compare the workspace shown with the one his teammates use.